# Keep or change? Adapting the Claude Managed Agents starter to your own task

The starter example for Claude Managed Agents (beta) asks an agent for the first 20 Fibonacci numbers in `fibonacci.txt`. Running on `claude-opus-5-6`, the agent writes a Python script, executes it in the sandbox and verifies the file, and the sample stream shows its text between uses of `write`, `bash` and `bash`. Here is how to sort that example's parts before reusing it.

**Keep the sequence.** Install an Anthropic SDK, define an agent, define an environment (the sandbox), create a session that links the two by ID, then message the session while streaming its events.

**Change the agent's identity to suit the job.** In Python the starter definition reads:

```python
from anthropic import Anthropic

client = Anthropic()

agent = client.beta.agents.create(
    name="Coding Assistant",
    model="claude-opus-5-6",
    system="You are a helpful coding assistant. Write clean, well-documented code.",
    tools=[
        {
            "type": "agent_toolset_20260401",
            "configs": [
                {"name": "web_search", "enabled": False},
                {"name": "web_fetch", "enabled": False},
            ],
        },
    ],
)

print(f"Agent ID: {agent.id}, version: {agent.version}")
```

The `name` and `system` values describe a coding helper, so a different role calls for different text. The result exposes `agent.id` and `agent.version`.

**Reconsider the tools each time.** The two web tools are off because a short script needs no web access. The rule behind that choice, granting only the tools the task requires, carries over. An agent that does use them under `limited` networking also needs its hosts in the environment's `allowed_hosts` list, or they return nothing.

**Decide where tools run.** The starter's environment has `"type": "cloud"`. Developers who want tools executing on their own infrastructure use a self-hosted sandbox instead.